A team lead building a recruiting tool added a step that merges different spellings of the same company or person. He now wants to know whether that step helped him find more of the correct names.

The evaluation cell in the Claude Cookbook knowledge graph guide, a Python notebook, answers this by scoring two things side by side against a hand-labeled gold set. The first is raw extractor output. The second is the same entities after passing through `alias_to_canonical`, the mapping from name variants to canonical names produced by entity resolution:

```python
resolved = {
    norm(alias_to_canonical.get(e["name"], e["name"]))
    for e in raw_entities
    if e["source_doc"] == doc_title
}
```

Here `norm` lowercases a name and applies the scorer's alias map. Resolved recall climbs when the resolver picks a canonical form that the alias map knows or that matches gold verbatim. A verbose form that the map lacks can lower it.